Three checks show whether an AWS workload is ready to be connected to the Claude API. Does the Lambda function, EC2 instance, ECS task, or EKS pod have an IAM role attached? Is either an AWS SDK or the `aws` CLI present in it? Can the person doing the setup create federation rules, federation issuers, and service accounts in the Claude Console for their Anthropic organization? A yes to each satisfies the practical prerequisites for Workload Identity Federation (WIF) on AWS.